The concept-to-visual-model table in the math reference of Anthropic's `k12-lesson-differentiation` skill names a primary visual model for each type of math concept. For part-whole or additive reasoning, it gives a tape diagram or part-whole diagram. Multiplicative, ratio or rate reasoning is paired with a double number line or ratio table. Fractions as quantities on a number line use a number line. Area or multiplication structure uses an area model or array. The table supports rule R4, which accepts visual organizers as below-level scaffolds when they match the mathematical concept.